`jsonl` and `yaml` serve different readers when the Anthropic CLI (`ant`) outputs a list or a stream. Scripts should parse `--format jsonl`, because the `yaml` form of lists and streams changes in `ant` 2.17.0 to one YAML list. A person who wants to see a live `stream`'s events as they arrive should pass `--format yaml` and leave `-r` off.

```sh
ant beta:agents list --format jsonl
```